**Q: Are there caps on marketplaces in Cowork? I'm planning whether to use one large repo or split plugins across many.**

Three default limits affect that decision. A marketplace in Cowork is a catalog that you install plugins from, and a Git repository containing plugin packages can serve as one.

| Limit | Default |
| - | - |
| Marketplace repository archive | 512 MB |
| Marketplaces you can add | 25 |
| Plugins per marketplace you add | 1,000 |

A single large repository has to stay within the 512 MB archive size and 1,000 plugins. Splitting into many repositories runs into the other cap, since you can add up to 25 marketplaces.